**Q: How should I lock down the AWS files on hosts that Claude Desktop SSH sessions use for Bedrock?**

Those files determine which AWS account receives the Claude Code engine's requests and which `credential_process` program runs outside the sandbox, so take four measures:

* Store them as regular files, not links, in a folder of their own directly under the home directory, such as `~/.aws`, with no project files in it.
* Allow only the user who signs in to read or write the files and their folder.
* Use `allowedWorkspaceFolders` to stop sessions from starting in the home directory itself.
* Choose credentials that expire where you can.

Host-profile sign-in for SSH remote sessions on Amazon Bedrock needs Claude Desktop 7.37095.0 or later and a Linux or macOS host.